Managing a memory store or a skill on a self-hosted Claude Managed Agents server doesn't have to start with writing code. Code and the `ant` CLI can do it by calling the API on the server, but a browser can too. Creating agents, running sessions, and handling environments and credential vaults are likewise possible without an SDK or CLI. The tool for this is the console that the server itself serves as a webpage.